Storing the tunnel token under a key such as `token` will not work with the MCP tunnel Helm chart in manual mode (`setup.enabled: false`; research preview on Claude Platform), because the chart reads specific key names. It looks for `tunnel-token` in one Kubernetes Secret, and for `tls.crt` and `tls.key` in the Secret holding the server certificate. Only the names of the Secret objects are configurable, and the settings for them are `external.tunnelTokenSecretName` and `external.serverCertSecretName`.